A school-bus routing service nearly empties out over the summer, and its developer wants the server certificate replaced earlier so that a failure surfaces while people are still at their desks. The service runs an MCP tunnel on Claude Platform (research preview), installed with the Anthropic Helm chart and programmatic access (Workload Identity Federation), where renewal is automatic.

Two Helm values control it. `serverCert.cronSchedule` decides when the CronJob, named after the Helm `fullname` with the suffix `-cert-renew`, runs `setup renew-cert`; the default is `0 0 * * *` UTC, once a day. `serverCert.renewBefore`, 30 days by default, decides how near expiry the certificate must be before the job acts, and outside that window each run does nothing. Earlier replacement means widening `serverCert.renewBefore`, since running the job more often changes nothing outside the window. Monitoring expiry and confirming that renewal completed remain the developer's responsibility.